**I figured the review-issue command in claude-cookbooks just sends people with usage questions off to Discord without answering. Is that how it works?**

That isn't what it says. For issues classified as questions, `.claude/commands/review-issue.md` in anthropics/claude-cookbooks tells Claude to provide helpful, direct answers when possible. The drafted reply should link to relevant documentation at https://docs.claude.com and reference specific cookbook examples if applicable. Discord (https://anthropic.com/discord) is suggested for ongoing discussion, alongside the answer. If the question turns out to be an API bug, Claude is told to direct the person to report it at the appropriate channel.